So that people visiting a pantry are greeted with the same consistency and clarity, and are never asked again for information they have already given, Mid-Ohio Food Collective records each visit in FreshTrak. The system was 17 years past its first iteration when Anthropic's case study was written. Its team had gathered ideas for nearly a decade but pursued only a fraction, limited by time, money and knowledge, according to the Director of Software Engineering who built it, Mark Mollenkopf.